At a record label, only release managers may schedule an album launch through the agent's tools. The MCP gateway checks who created the session, and its code lets a request through when that information is absent, which a colleague flags in review.

The colleague is right. On self-hosted Claude Managed Agents with single sign-on, a tool call's agent identity token (a short-lived JWT naming the agent) can identify the session's creator in `actor_sub`, but the claim is not always there. Tokens that can lack it include:

* a tool listing's token
* the token for a subagent's call
* all tokens of a session created by the server API key

Where a rule depends on the caller, the receiver should refuse any tool call with no `actor_sub`. Otherwise a subagent, or a session started with the server API key, could schedule a launch with no release manager named.